# Troubleshooting: Claude API calls return 403 or 404 in a Claude Code cloud session

**Symptom.** A program running inside an Anthropic-hosted Claude Code cloud session calls the Claude API with an API key and gets HTTP 403 with this message:

```text
Access restricted by network policy. Contact IT Administrator.
```

That is the response for most blocked calls. File uploads and downloads return HTTP 404 instead, and some Managed Agents errors begin with one of these strings:

```text
Requests sent from a sandbox with restricted network access
The organization that sent this request is not allowed from this sandbox
```

**Cause.** Starting the week of December 14, 2026, some Claude API calls made with another organization's credential fail when the session's environment has **None** or **Limited** network access. A key that you created yourself in Claude Console is affected too. Sessions run in your claude.ai organization, so the Console key counts as another organization's.

**Affected requests.**

| Period | Blocked calls include |
| :- | :- |
| Starting the week of December 14, 2026 | Messages, Files, and Managed Agents requests, and scheduled task triggers |
| From January 13, 2027 UTC | Also Admin, Analytics, and Compliance API requests |

**What to check.** Confirm that the session is Anthropic-hosted, that **Network access** in the environment dialog is **None** or **Limited**, and that the credential comes from an organization other than the claude.ai organization that runs the session.

**Fix.** Keep the Console key and move the program: run it on your own machine, in CI, or on your servers. When the program has to run in the session, the alternative is to allow API keys from other organizations on your plan's **Capabilities** page.